A bootcamp student has Claude Code run a command that downloads sample data from a website. On her laptop a prompt asks whether to allow the connection, while a classmate's identical command is simply blocked.

Both are seeing Bash sandboxing, the Claude Code feature in which the operating system limits the hosts that shell commands can reach. A host is a website or server named by its domain, such as `example.com`. Sandboxed commands can connect to hosts on the allowed list, and that list starts empty. For any other host, the permission mode decides the result: the user is asked, the command connects, or it's blocked.

Choosing **Yes, and don't ask again** on the network prompt adds a `WebFetch(domain:host)` allow rule, and Claude Code can apply such rules from settings files to sandboxed commands.